An MCP client finds out which authorization server to use from the protected resource metadata that the MCP server, in its role as resource server, returns. After validating that metadata, the client constructs the authorization server metadata URL and calls `GET /.well-known/oauth-authorization-server` on the authorization server rather than on the MCP server. This hand-off appears in the sequence laid out by Model Context Protocol proposal SEP-985, created 2025-07-16. Since the proposal was finalized, binding requirements have come from the current specification and its changelog.